`/privilege-log-review`, a skill in the litigation-legal plugin of Anthropic's claude-for-legal repository, gives Claude a short sequence to follow. Claude first loads the review protocol and the privilege log format from this file:

```
~/.claude/plugins/config/claude-for-legal/litigation-legal/CLAUDE.md
```

Each entry is then classified as obviously privileged, obviously not privileged, or needing attorney review, with reasons given for the flags. The output is a reviewed log with flags, and an attorney reviews all of those flags before production.